A logistics company moves its shipping-label parser from the Claude API to Amazon Bedrock. Its handler for schema mismatches, which looks for `stop_reason: "schema_enforcement_failed"` in a successful response, misses the failure, and a 400 error turns up in the logs.

The parser relies on structured outputs, which constrain Claude's reply to a JSON schema. On the Claude API, models later than Claude 5.5 can report a mismatch through that stop reason with a 200 status. Amazon Bedrock delivers the same failure differently: a non-streaming request returns a 400 error, and a stream terminates with an error. For JSON outputs, the 400 message says "the response could not be completed to match the schema." The streaming error might give no reason.

On Bedrock, this case belongs in the error-handling path, and that code can't rely on stream errors explaining themselves.